**Q: QuickBooks Payroll says we have no employees, yet the employee list is full. What does payroll-prep do with that?**

The payroll-prep skill in Anthropic's small-business plugin treats this as a self-contradicting source, which is a tool defect. An empty source, where lists return no rows, is a data gap instead. The skill's example is `qbo_payroll_get_company_payroll_readiness` answering `has_employees: false` and `run_payroll_ready: false` while `qbo_payroll_get_employees` returns a `total_count` of 50 for the same company. It then uses the employee list as the roster and stages no run while readiness says not ready. It states both numbers to the owner in one line so the contradiction is on record. The outcome is a validated run sheet that the owner keys into QuickBooks Payroll.